Memory, Projects and Instructions for Claude are the three features Anthropic's product overview lists for carrying context forward. Memory lets Claude remember context from past conversations. Projects keep context, instructions and files organized by project. Instructions for Claude are preferences that apply across every conversation. Beyond these, Claude can repeat a saved skill the user's way.